A regular at an online boutique complains to the support lead that she must restate her budget and "no animal leather" rule on every visit. The lead asks engineering whether the assistant could simply know.

Memory stores in Claude Managed Agents fit this need. A memory store is a container of text files that persists across sessions and is mounted as a directory for the agent. In the Claude Cookbook shopping example of April 24, 2026, whose default model is `claude-sonnet-4-6`, a second, new session was attached to the same store as the first. The customer wrote only, "Hey, I'm back! I need a bag for work. Any recommendations?"

The agent listed `/mnt/memory/shopper-preferences/`, read `preferences.md`, and recalled earth tones, a budget under $200 and vegan leather only before recommending bags. Its attachment instructions told it to check the store at the start of every conversation. The feature is in public beta, so the API may change.